An organization with several Compliance Access Keys or Admin API keys can work out which one made a given Compliance API access in two steps. On the request side, narrow the Activity Feed query by passing `activity_types[]=compliance_api_accessed`. On the client side, check each activity's `actor.type`, and where it is `api_actor`, the key is identified by `actor.api_key_id`. The resulting record may be missing accesses, because not every call to the Compliance API leaves an activity behind.